**Where a `capp_` identifier goes when listing a Bundle's repositories**

A string that begins with `capp_`, such as `capp_011CZkZjLP1cWxj5EtMmdgbq`, has the form of a Claude Tag Bundle's identifier. When a caller asks the Claude API which GitHub repositories that Bundle grants Claude write or read-only access to, the identifier goes into the URL path:

```
GET /v1/organizations/claude_tag/bundles/capp_011CZkZjLP1cWxj5EtMmdgbq/repositories
```

That segment is the path parameter `bundle_id`, and the beta Get Bundle Repositories endpoint takes no other path parameter.